# Decision guide: CLI sign-in or Workload Identity Federation for flagged-message reads

On Claude Platform, reading the flagged messages of a Safety Case (a case Anthropic sends your organization to investigate) calls for an access token with the `flagged_messages:read` scope. The Safety Cases API is in beta and belongs to the Compliance API. There are two ways to obtain the token, and the choice depends on who does the reading.

| Question | CLI sign-in | Workload Identity Federation |
| --- | --- | --- |
| Who is it for? | A person on their own computer | A workload |
| How is it set up? | `ant auth login --profile flagged-messages --scope flagged_messages:read` | A federation rule created in the Claude Console with the `flagged_messages:read` scope |
| What needs care? | The profile becomes active for every client on the computer | The rule must match one exact workload identity |

**Pick CLI sign-in** when an investigator reads messages by hand. Expect a side effect: other tools on that computer now use `flagged-messages` as their active profile, and since its token is good only for reading flagged messages, their other requests fail.

**Pick federation** when a service does the reading. Give the rule's service account the admin role as well.

Three points hold whichever route you take:

- You need the admin role in your Claude Console organization.
- The token reaches all workspaces in its organization. Obtaining it for a single workspace does not narrow it.
- The CLI and the SDK find the token through your sign-in or your federation settings. `ANTHROPIC_API_KEY`, `ANTHROPIC_AUTH_TOKEN`, and any other overriding variable must be unset before you read.